**Deleting a Plugin without a beta header**

A Claude Enterprise organization can delete a Plugin through the Plugins API with no beta header at all, provided that the request includes `anthropic-version`, as in `anthropic-version: 2026-10-21`. That version header becomes mandatory whenever the beta header is absent from a call to `DELETE /v1/organizations/plugins/{plugin_id}` (Delete Plugin). Clients that do send the beta header are accepted as well. Its full form is `anthropic-beta: ce-plugins-2026-09-01`.